**Q: Just checking my understanding of Claude for Manufacturing: saying "go ahead" keeps things moving but doesn't sign off a draft I haven't read?**

That is right. The plugin's `approval-gates.md` calls phrases like this generic continuation and lists four examples: "carry on," "use what you have," "set us up" and "go ahead." They move the work forward, so a skill may keep going after hearing one. They do not approve something you have not yet been shown in full. If you say "go ahead" before a draft is on your screen, the skill still has to show you the complete draft and get your approval of it.